# Troubleshooting Claude Tag in an on-call Slack channel

**You aren't sure Claude can see your dashboards.**
Ask `@Claude what can you access from this channel?` to learn which connections the channel has. Watching alerts needs a Monitoring connection, for example Datadog, Sentry or PagerDuty. When a connection is missing, an admin can add it.

**Checks keep mentioning alerts the team knows are harmless.**
Give Claude the list. On the channel's **Configure** page, enter the alerts your team already regards as false alarms in the **Channel instructions** field. Claude then skips them.

**The standing alert watch has posted nothing for several checks.**
Silence can be the expected behavior. A standing watch is a routine that compares the alerting dashboard with its last known state on a schedule and investigates whatever is new. It posts only when something changed, so a check that finds no change produces no message.

**An alert investigation wasn't aimed at diagnosis, or left a poor trail for the next person.**
Look at the prompt's wording. Including "when it started, what changed around then" directs Claude toward diagnosis. Including "post findings here" in a reply to the alert keeps the record in that alert's thread for whoever takes it over.

**You need more structure for the channel as a whole.**
The On-call kit at github.com/anthropics/oncall-kit offers reference playbooks, templates and guided setup for an on-call channel.